DrugCore, one of the six data collections (Cores) in the Amass Connector for Claude, holds 22K+ harmonized drugs and molecules according to the connector's listing, and 5,200+ of them are approved. The collection carries modality, mechanism of action, targets, development stage, synonyms, structures and ChEMBL relationships for its drugs and molecules.